**When is a full log-out and sign-in actually necessary for a Claude for Outlook user on an `anthropic`-format gateway?**

Only when two things are both true: `GET /v1/models` can't include any Claude models, and the gateway can't serve the ID shown on the `model` line of that user's failed message (found through Copy error details). The user then logs out, signs in again, and types a model ID on the "Enter model name" screen. Give them the exact Anthropic model ID of an Outlook-supported model that your gateway serves, such as `claude-opus-5` for Claude Opus 5. Verify it beforehand, because the add-in doesn't test that ID during sign-in and a mistake surfaces only when a message fails. Warn the user that logging out deletes their saved Outlook conversations, writing style, and what Claude has learned about their writing.